**Q: Has Anthropic published anything on how its own staff use Claude in Slack? I'd like real examples to show my team.**

Yes. "How Anthropic employees use Claude Tag," written by Aleksandra Todorova and dated August 28, 2026, covers this. Claude Tag is the product that lets you tag @Claude in chat tools like Slack. The article highlighted three internal workflows: producing customer-ready collateral, compiling weekly issue reports, and running legal review. It included the prompts the employees used, so readers could borrow or adapt them. Anthropic also said in the article that it had assembled more than a dozen Claude Tag use case examples inspired by its own work, along with specific prompts and setup instructions.